Suppose a facilitator wants the Claude Agent SDK workshop (anthropics/agent-sdk-workshop, Python) to cover a use case it lacks. They begin by duplicating `extend/_template/` as `02-breakouts/your-name/`, then write the mock data in JSON. Third comes `config.py`, and fourth a scenario whose obvious move is wrong, known as the edge case. The README is written fifth, and an entry in the table in `02-breakouts/README.md` comes last. These six steps, in this order, produce a new breakout, the workshop's name for a session where attendees assemble an agent from pre-built parts.